After a teammate pushed fixes, Mei wanted another thorough look at the pull request and phrased it the way she would to a colleague. Nothing started.

```text
/code-review ultra check PR 123 again
```

Ultrareview, Claude Code's research preview cloud code review, doesn't launch when the text after the command combines a PR reference with other words. Claude Code asks the user to rerun in one of two ways. To review the pull request, which must be on `github.com`, Mei passes the number alone:

```text
/code-review ultra 123
```

To review her current branch instead, she drops the PR reference. Any remaining multi-word text becomes a note that Claude shows in the launch dialog and relates the findings to:

```text
/code-review ultra check my auth changes
```

Since Mei's goal is her teammate's pull request, the number-only form is the one she needs.